Keeping image analysis by Claude one swipe away on iOS 18 or later means editing Control Center. On an iPhone with Face ID it opens with a downward swipe from the top-right corner, while an iPhone with a Home button uses an upward swipe from the bottom. The plus sign at the top left begins editing, and "Add a Control" at the bottom of the screen opens the controls gallery. The entry to tap there is "Analyze Photo with Claude", from Claude for iOS. Dragging it afterward changes its position.